The `Google Cloud` row in the output of `ant auth status` shows whether the `ant` CLI is using its settings for Claude Models on Google Cloud (Anthropic managed): the row should be marked `(active)`. The check matters because an API key, an authentication token, a configuration profile, or Anthropic's federation variables can take precedence over the Google Cloud settings, so competing settings should stay unset. If you supplied the settings as flags, such as `--google-cloud-project` and `--google-cloud-workspace-id`, give `ant auth status` those same flags.